**What each retrieved message contains (Python Agent SDK)**

When the Python Agent SDK returns a past session's messages, every entry tells you who spoke, which message it is, and what was said. The role, limited to `"user"` or `"assistant"`, is in `type`. The message's own unique ID is `uuid`, its session's ID is `session_id`, and the raw content, typed `Any`, is `message`. Subagent origin is recorded in `parent_tool_use_id` and, from version 0.2.140 on, `parent_agent_id`. These six properties make up `SessionMessage`, produced by `get_session_messages()`.

```python
from claude_agent_sdk import get_session_messages

messages = get_session_messages("550e8400-e29b-41d4-a716-446655440000")
replies = [m.message for m in messages if m.type == "assistant"]
```